**Scope of the Claude apps gateway AWS Terraform module**

The Claude apps gateway AWS Terraform module, in the anthropics/claude-code repository, covers sections 1–7 of the AWS walkthrough on its ECS track. In order, it provisions security groups, the task and execution IAM roles, an ECR repository, RDS for PostgreSQL in private subnets, Secrets Manager secrets, and an ECS Fargate service behind an internal Application Load Balancer (ALB). It creates no network, which sets it apart from the GCP example. The VPC and the private subnets are walkthrough prerequisites, and the operator passes them in as variables.